**Get Chat Project Usage (Claude API, beta)**

Get Chat Project Usage is the beta Claude API endpoint at `GET /v1/organizations/analytics/apps/chat/projects`. It returns activity metrics for each chat project in an organization for a given day. Rows are sorted by project ID and delivered with cursor-based pagination. Only organizations on a Claude Enterprise plan can use it, and the API key must carry the `read:analytics` scope.

```bash
curl https://api.anthropic.com/v1/organizations/analytics/apps/chat/projects \
    -H 'anthropic-version: 2026-10-21' \
    -H "Authorization: Bearer $ANTHROPIC_API_KEY"
```